Hana, who sponsors a change to the Model Context Protocol (MCP) specification, reasons that opening the vote just before a cutoff will lock in the looser rules. MCP's SEP-3398 (accepted 2026-10-14) says otherwise. The rules that apply are those in effect when the vote concludes, even if it began before a freeze, and a scheduled vote has to conclude and pass before the applicable soft or hard freeze.

Approval is no shield at merge time either, because a change must obey whichever freeze rules hold when it is merged. Soft freeze comes 2.5 months before release, and after it only corrections within the frozen scope can proceed. Hard freeze comes 1 month before release, and after it a change has to meet the emergency criteria and the full Core Maintainer voting requirements. Hana should schedule backward so both the vote and the merge land in time.